**Q: Midway through recreating `data/` without a backup, on the second machine of our Docker Compose MCP tunnel in Claude Enterprise. Setup originally created our CA, so I run setup here to get certificates back, right?**

A: Not on an added host. There you copy the certificate from the first host, unless you use your own server certificate. The full set of cases for a rebuild without a backup:

- **Your own certificate authority (CA):** on the first host, copy it in with the command from certificate setup.
- **Your own server certificate:** use the copy command from certificate setup, on any host.
- **A CA that setup created:** run setup with a new token, on the first host.
- **An added host without your own server certificate:** copy the certificate from the first host.